**Messages start over, the tool list does not**

A long Opus 5.5 session in the Claude API reaches the point where the server summarizes it. From the resulting block onward, message history is verified afresh, yet a changed `system` prompt or a different `tools` set would still be caught, since both stay under the preserved-thinking check. That block comes from threshold compaction. Server-side compaction, along with context editing, is the preferred way to shorten conversations on models with preserved thinking.